After uploading a file for use with Claude, a developer can read its name from `filename`, its MIME type from `mime_type`, its size from `size_bytes`, and its creation time from `created_at`. The `downloadable` flag and a possibly `null` `expires_at` appear too, beside an `id` such as `file_011CNha8iCJcU1wXNR6q4V8w`. Together with `type` set to `"file"`, these fields make up the Files API upload response.